**What does a staleness check look like in Bash for a cached Claude Code status line?**

The Bash caching example for the Claude Code status line wraps the test in a function called `cache_is_stale()`. It is true when the cache file is absent, or when the current time from `date +%s` minus the file's modification time exceeds `$CACHE_MAX_AGE`:

```bash
CACHE_MAX_AGE=5  # seconds

cache_is_stale() {
    [ ! -f "$CACHE_FILE" ] || \
    [ $(($(date +%s) - $(stat -c %Y "$CACHE_FILE" 2>/dev/null || stat -f %m "$CACHE_FILE" 2>/dev/null || echo 0))) -gt $CACHE_MAX_AGE ]
}
```

Here `CACHE_FILE` is the path of the per-session temp file. The script then writes `if cache_is_stale; then` around its git commands. Keep the Linux form `stat -c %Y` ahead of the macOS form `stat -f %m`, or the arithmetic breaks on Linux.